Halfway through a conversation about a grant application, a nonprofit director realizes that Claude would help more if it could see the drafts in her Google Drive. She would like to check what can be linked up without hunting around elsewhere for a list.

Connectors, which give Claude access to outside tools such as Google Drive, can be browsed from inside Claude in two ways. The first is to open **Customize > Connectors** from the left sidebar. The second is to click the **+** button in the lower left of the chat window and then select **Connectors**. Since the director is already in a chat, the + button is the nearer route. Either one shows her the connectors, where she can look for Google Drive.